No browser action executes on Anthropic's side when Claude works with webpages through the browser use tool on Claude Platform. Claude requests the actions, and the developer's application performs each of them with browser automation that it operates itself. The component of that application responsible for controlling the browser and generating the tool results is known as the executor.